**Two calls to start every Managed Agents outcome, one to create the session and one to send the event. Can I cut that to one? Any traps?**

You can. In Claude Managed Agents (beta), pass a single `user.define_outcome` event in the session's `initial_events` array when you create the session. It is the same event with the same rules, delivered in one round trip. Two mistakes reject the whole create with a 400: putting more than one `user.define_outcome` in that array, and including one without a `rubric`, the Markdown criteria that the grader scores against. Since the 400 applies to the entire create, check that the array has exactly one outcome and that its rubric is present.